# Questions about unsafe worktree refusals on resume in Claude Code

*A worktree binding ties a Claude Code session to its git worktree, the separate checkout where it edits files.*

**What does `Did not re-enter your worktree <path>` mean?**
On an interactive resume, Claude Code found the binding unsafe, cleared it, and let the session continue without isolation. The specific refusal is part of the message.

**Should I always recreate the worktree?**
No. Recreation fixes some refusals, while others call for a different path. For example, `it contains the protected checkout` means the refused directory is a parent of the main checkout, so change the path and don't delete the directory.

**What happens in `claude -p` or the Agent SDK?**
The session isn't started. Claude Code prints `Error: cannot resume into worktree <path>: ...This session was not started.` and clears the binding before it exits. The following resume runs in the current directory without worktree isolation. Versions before v2.1.260 never wrote that clear, so retries kept failing with the same error.

**Do those errors need different fixes?**
They don't. The refusal ending embedded in a non-interactive error is the same one the interactive notices use, and it corresponds to the recovery for `Refusing to use <path> as an isolation worktree` endings.

**Where is the clear stored?**
In the session transcript.

**What if transcript writes are suppressed?**
Interactively, the message reports that the binding could not be cleared and that the worktree will be re-checked on a later resume. Non-interactively, the error warns that the same command will be refused again, and offers `--fork-session` or a new conversation as ways to go on without the worktree.